# How to Redact a Memory Version on Amazon Bedrock with curl

A memory version is one entry in the history of a memory held in a memory store. The Claude API on Amazon Bedrock can redact a single version through the beta endpoint `POST /anthropic/v1/memory_stores/{memory_store_id}/memory_versions/{memory_version_id}/redact`.

**1. Collect the two IDs.** Both are string path parameters. Put the ID of the store that holds the version, which looks like `memstore_...`, in `MEMORY_STORE_ID`. Put the ID of the version to redact, which looks like `memver_...`, in `MEMORY_VERSION_ID`.

**2. Set the region and AWS credentials.** The request goes to a regional host, `https://bedrock.$AWS_REGION.amazonaws.com`, and is signed with AWS SigV4 for the `bedrock` service. Set `AWS_REGION`, `AWS_ACCESS_KEY_ID`, `AWS_SECRET_ACCESS_KEY` and `AWS_SESSION_TOKEN`. The session token travels in the `x-amz-security-token` header.

**3. Add the Anthropic headers.** The endpoint accepts two, and both are optional. `anthropic-version` is a string, and `anthropic-beta` is an array of AnthropicBeta values. The command below uses `2026-10-21` for the first and `managed-agents-2026-04-01` for the second.

**4. Send the POST.** It carries no request body, since the URL already identifies the target version.

```bash
curl https://bedrock.$AWS_REGION.amazonaws.com/anthropic/v1/memory_stores/$MEMORY_STORE_ID/memory_versions/$MEMORY_VERSION_ID/redact \
    -X POST \
    -H 'anthropic-version: 2026-10-21' \
    -H 'anthropic-beta: managed-agents-2026-04-01' \
    --aws-sigv4 "aws:amz:$AWS_REGION:bedrock" \
    --user "$AWS_ACCESS_KEY_ID:$AWS_SECRET_ACCESS_KEY" \
    -H "x-amz-security-token: $AWS_SESSION_TOKEN"
```

The region appears twice in this command, once in the hostname and once in the `--aws-sigv4` argument, and both come from the same variable.